An aquarium's lone developer is building an internal panel with controls for the safeguards on its Claude Console organization: permitted network addresses, monitoring destinations and so on. Which credential should the panel send?

The Admin API classes these as security and monitoring sensitive actions, which need an `org:admin` access token by default. Paths follow `https://api.anthropic.com/v1/organizations`:

```
POST   /ip_allowlist
POST   /compliance_settings
POST   /telemetry_destinations
POST   /telemetry_destinations/{destination_id}
DELETE /telemetry_destinations/{destination_id}
POST   /telemetry_destinations/{destination_id}/test
POST   /telemetry_destinations/{destination_id}/workspaces/{workspace_id}
DELETE /telemetry_destinations/{destination_id}/workspaces/{workspace_id}
```

The first replaces the IP allowlist, and the second turns the Compliance API on or off. The remaining six handle OpenTelemetry destinations: adding, changing, deleting and testing one, then adding or removing a workspace on it. Sent with an API key under default settings, any of them returns a 403 with `api_key_sensitive_actions_disabled`.